**Architecture decision record: cited lookups against a parts manual on the Claude API**

**Status:** accepted.

**Context.** Our service asks many separate questions of one long parts manual. Each answer must yield fields such as `part_number` and `torque`, and mechanics want to see the passage behind every value. The citations feature of the Claude Messages API returns those passages.

**Option rejected: structured outputs.** A strict JSON schema leaves no place for citation blocks interleaved with text, so the features are incompatible. With citations enabled on any `document` or `search_result` block, adding `output_config.format` returns a 400 error. The deprecated name `output_format` fails the same way.

**Decision.** We list the fields in the prompt and ask `claude-opus-5-6` for one "field: value" line each, with the manual cited per line and nothing but the value after the colon, no explanation or quotation. Our code builds the record from those lines. The user content in the Python SDK is:

```python
content = [
    {
        "type": "document",
        "source": {"type": "text", "media_type": "text/plain", "data": manual},
        "citations": {"enabled": True},
        "cache_control": {"type": "ephemeral"},
    },
    {"type": "text", "text": extraction_prompt},
]
```

**Consequences.**

- Placing `cache_control` on the top-level document block caches the manual, so subsequent requests with the same text benefit from it. The manual must reach the minimum cacheable length.
- Caching covers the documents being cited. The citation blocks generated in responses can't be cached directly.
- Citations also work with batch processing and token counting, so both remain open to us for bulk runs and for sizing requests.
- No schema enforces the reply's shape, so parsing and validating the lines is our responsibility.